**Send now (ctrl+enter) in Claude Code 2.1.286**

The send-now key in Claude Code, ctrl+enter, was updated in two ways in version 2.1.286 on September 30, 2026. When a skill's own shell command was running, pressing it moved that command to the background; earlier it had ended the command. In a subagent's view, the key also moved the subagent's running command to the background, so that the message you sent was read right away.